One final result, sent after the tool is done and free of text, images and documents, is the correct answer to a call that returns `tool_reference` blocks. Two 400 errors of the Claude Messages API guard this. Putting the blocks in an async call's running or late result returns ``a `tool_result` that holds a `tool_reference` block``, even when they stand alone. In an ordinary result, adding other blocks beside them returns `cannot be mixed with other content`.